**Turning down a too-large MCP skill without downloading it**

No download is needed to learn that a skill is too large. An MCP host can count the files in the skill's `resources` array and add up the byte lengths given in each `size` field, then compare the results with 512 entries and 16 MiB. If it refuses the skill for that reason, the user should get an explanation, not an unexplained failure when a file is read later. SEP-2640, the Model Context Protocol Skills Extension proposal (created 2026-04-23, status Final), makes this entry-only limit check possible by requiring the array to be complete.